To write your own Claude Code prompts instead of only copying examples, it helps to see the pattern that makes an example effective. That explanation is available for the example prompts Anthropic gathered from guides such as Best practices, Common workflows, and How Anthropic teams use Claude Code. In the prompt library, where those examples are collected, select a prompt's title and read the part named **Why this works**.